**Q: I copied a user's Claude Desktop on 3P folders to her new machine. The files are all in the right paths, so permissions can't be the issue, right? Her Code sessions are still missing.**

Correct paths aren't the only requirement. When you move a user's data in Claude Desktop on third-party (3P) by copying the application-data directory and related folders to a new device, that user must also own the copied files. Ownership is one of the things to verify whenever chats, tasks, Code sessions, or projects are missing after a copy, so confirm that the files belong to her. If they do, move on to the other checks: the contents of the `ant-did` file, and whether both devices use the same organization.